**Does each message a user sends to an Office agent show up as one flat log record in our collector? And which fields hold what the user actually typed?**

It arrives as a tree, not a single record. When Office agents export to a custom OpenTelemetry collector, each user turn produces a parent/child tree made of up to five span types, with `agent.query` as the root and spans such as `agent.stream` beneath it.

To find user-generated data, look for attributes tagged [content] in the span schema. Those attributes make up your audit payload. Examples on the root span are `user.message`, which holds the first 4000 characters of the prompt, and `document.url`, the address of the open Office document.